**Q: Did Rakuten's Yusuke Kaji think people had worked out what Claude Fable 5 is best used for?**

He thought they had not yet done so. In Anthropic's July 2026 article, Kaji, General Manager of AI for Business at Rakuten, said, "I think we as a society still haven't found the model–task fit yet for Claude Fable 5." He added that it already stood out as a model that "crossed the line and came over to our world." Kaji also held Anthropic to its own advice, which was to build for the model coming in three or six months rather than the current one.